No download or encoding step is needed in Python code when the PDF that Claude should read has a web address. The address and the question go into a single user message as two content blocks, and the message is sent to `claude-opus-5-6` through the Messages API:

```python
client = anthropic.Anthropic()
pdf_url = "https://assets.anthropic.com/m/1cd9d098ac3e6467/original/Claude-3-Model-Card-October-Addendum.pdf"

message = client.messages.create(
    model="claude-opus-5-6",
    max_tokens=1024,
    messages=[
        {
            "role": "user",
            "content": [
                {"type": "document", "source": {"type": "url", "url": pdf_url}},
                {"type": "text", "text": "Summarize the evaluation results."},
            ],
        }
    ],
)
print(message.content)
```

This form, available where the platform permits it, is a `document` block with a `url` source.